**Q: Code session had Summary view selected. Updated Claude Desktop, now it looks different and Summary isn't in the menu. Bug?**

It isn't a bug. Claude Desktop v1.46388.1 (2026-09-04) removed the Summary transcript view from the Code session's Transcript view menu, and sessions that had Summary selected open in the Normal view. That switch to Normal explains the change you noticed.

If you want to control which view new sessions start in, v1.52386.0 (2026-09-10) added a default transcript view setting. You can pick Normal, Thinking, or Verbose under Settings > Claude Code, or make the current view the default from a session's Transcript view menu.